**Structured outputs: schema conformance and its limits**

Structured outputs make a Claude Messages API response follow a schema, producing guaranteed, schema-validated JSON. An `enum` in the schema also limits a value to fixed options, apart from capitalization on Claude 5.5 and earlier models. On models that reject a prefill (an `assistant` message placed last in `messages`), structured outputs are the alternative for JSON that follows a schema. On Claude 4.5 and earlier models, a request that combines a prefill with `output_config.format` returns a 400 error.